When zero data retention is a requirement for a request that gives Claude retrieved documents to attribute, Claude Platform has an eligible feature for the job: search result content blocks, whose type is `search_result`. Two conditions come with that answer. Covered Models are subject to restrictions, so the model in use matters. The endpoint named as applicable is `/v1/messages` with a `search_results` source.